Luis is on call when his service starts failing to read one of Anthropic's lists of qualifying organizations. The logs say only "request failed," because the original code discarded the response body.

The service calls the Claude API's beta Get Eligibility List endpoint, `GET /v1/user_profiles/eligibility_lists/{eligibility_list_id}`, which only Anthropic-approved platforms can use. It reads one version of the list of organizations that meet an Anthropic policy's definition. The endpoint has two error codes of its own, and each arrives as the value of `error.details.error_code` in the response body:

- `eligibility_list_not_found`, with HTTP status 404
- `authorization_check_unavailable`, with HTTP status 503

Luis changes the handler to log both the HTTP status and `error.details.error_code`, so the two cases are distinguishable. He also keeps a fallback branch, since the endpoint can return the Claude API's general HTTP errors as well as these two.